The deal-stage check of `crm-autopilot`, in Anthropic's small-business plugin, looks for signs that a deal has moved stage, for example a proposal sent, a contract signed or a loss to a competitor. Evidence includes explicit language in email or meeting notes such as "we're moving forward," "we signed," or "we went with [competitor]," or a change in meeting cadence. The skill tells Claude to flag only and never change HubSpot's `dealstage` automatically. The evidence is surfaced and the user decides.